A summary of overnight developments and key catalysts, prepared as a morning note, is one output that a Claude plugin's marketplace listing shows how to request. The sample wording is "Generate a morning note summarizing overnight developments and key catalysts". It sits under the label Morning Note on the page for the Equity Research plugin, alongside examples for Earnings Analysis, Initiating Coverage and Idea Generation.